Developers using message threads on the Claude API should know that one kind of server-side summarization is closed to them. The kind triggered by the application's own request, which uses the `compact-2026-09-04` beta header and the top-level `compaction` parameter, does not work with threads. That unavailable beta feature is compaction on demand.